**A value in my `ant` request body is a social handle that begins with an at sign. How do I keep it literal?**

Escape the leading `@`. In a stdin document or a structured flag value such as `--message`, the `ant` CLI for the Claude API uses that character to mark a file reference, so a handle like `@username` needs a backslash escape to be sent as text.

The right form depends on how the string is quoted in the YAML or JSON:

- Unquoted or single-quoted YAML takes one backslash: `\@username`
- Double-quoted YAML or JSON takes two: `"\\@username"`

Look only at the quotes inside the document or flag value when you choose. The shell's quotes around the argument don't determine which escape applies.